**Q: New to this. What actually happens to my conversation when Claude API compaction kicks in?**

Once your agent's context crosses the token threshold you set (the trigger, minimum 50K), the older conversation is replaced by a summary that the model writes. Context size drops sharply, and the agent keeps working on its task from that lean window rather than one that grows forever.

You enable it with the `compact-2026-01-12` beta and a context edit, shown here in Python:

```python
betas = ["compact-2026-01-12"]
context_management = {
    "edits": [
        {
            "type": "compact_20260112",
            "trigger": {"type": "input_tokens", "value": 180_000},
        }
    ]
}
```

The response contains a typed compaction block. Send it back as `{"type": "compaction", "content": block.content}`, and the API drops everything before it on the next request.